Three identities need permissions before a landscaping company's quote writer launches: the service account that drafts quotes, a maintenance script that calls a path starting with `/v1/organizations/`, and the team lead, who wants to view settings in a browser. The administrator doesn't want to hand everyone the broadest role.

The company uses Claude Models on Google Cloud (Anthropic managed), the Anthropic-operated Claude API, where Google Cloud IAM roles control access. The roles map to the three needs like this:

- The service account makes ordinary API calls, so it needs `roles/claude.user` on the project.
- The script calls an organization-level route, which requires `roles/claude.admin`.
- The team lead wants the Claude Console, and `roles/claude.admin` is the only predefined role that opens it.

These roles belong to this platform only. Vertex AI, which Google operates, uses Google's own roles.